**`max_tokens` for agentic coding on Claude Opus 5.6**

`max_tokens` is a token limit that includes the model's thinking, whether or not that thinking is returned to you. For agentic coding with Claude Opus 5.6, set it to 128,000 and stream the response, since a smaller limit can cut off a long turn. The Java and PHP SDKs call the parameter `maxTokens`, and the C# and Go SDKs call it `MaxTokens`.